**Q: I'm looping over `receive_response()` and getting several kinds of objects. Which one has the answer, and can I see what the run cost?**

`ClaudeSDKClient.receive_response()` in the Python Claude Agent SDK yields four event types. `SystemMessage` holds session init metadata. `AssistantMessage` carries text blocks or tool-use blocks. `UserMessage`, despite its name, contains tool-result blocks. `ResultMessage` always comes last and has `.result`, `.usage` and `.total_cost_usd`, which covers both of your questions.

Given an open `client` that has already sent a query, collect the events and read the final one:

```python
messages = []
async for event in client.receive_response():
    messages.append(event)

final = messages[-1].result
cost = messages[-1].total_cost_usd
```

Indexing with `-1` is safe because `receive_response()` guarantees that `ResultMessage` is the last event yielded.